A slow Power BI report may have its bottleneck in a visual, in DAX, in the model, or in the source. Telling these four apart, and using Performance Analyzer to diagnose the slowness, is the stated job of one skill in the Claude marketplace plugin Power BI Skills - Automations.app. The listing names that skill `power-bi-performance-diagnostics`.